# How to rename a Managed Agents session with curl

Managed Agents, a beta part of the Claude API, gives each session a human-readable `title`. To change the title of a session that already exists, call Update Session, which is `POST /v1/sessions/{session_id}`. The path parameter `session_id` is a string that names the session to modify.

**1. Set two shell variables.** Put the session's ID in `SESSION_ID` and your key in `ANTHROPIC_API_KEY`.

**2. Choose the title.** The `title` field is optional and accepts a string or null. A string needs at least 1 character and at most 500.

**3. Send the request.**

```bash
curl https://api.anthropic.com/v1/sessions/$SESSION_ID \
    -H 'Content-Type: application/json' \
    -H 'anthropic-version: 2026-10-21' \
    -H 'anthropic-beta: managed-agents-2026-04-01' \
    -H "Authorization: Bearer $ANTHROPIC_API_KEY" \
    -d '{
          "title": "Order #1234 inquiry"
        }'
```

Update Session defines three optional headers. `anthropic-version` is a string, sent here as `2026-10-21`. `anthropic-beta` is an array of beta values, and this call passes `managed-agents-2026-04-01`. The third, `anthropic-workspace-id`, is a string that this call leaves out. The host `api.anthropic.com` is for direct calls to the Claude API; Claude Platform on AWS and Google Cloud (Anthropic managed) use other hosts and other credentials.

**4. Check the result.** Success is HTTP 200 with a `BetaManagedAgentsSession` object in the body. Its `type` is `"session"`, and its `title` now reads `"Order #1234 inquiry"`. The same object carries other session fields, such as `id`, `status`, `agent`, `budget`, `metadata`, `usage` and `updated_at`.